**Q: We run our sales out of Pipedrive, and I'd hate to migrate. If Anthropic's Small Business plugin has no connector for my CRM, will it nudge me to switch to one it supports?**

It is written not to. When an owner's tool has no connector, the plugin's smb-onboard skill has Claude offer a Zapier connection and a fallback, state each trade-off in one line, and leave the decision to the owner. The skill says never to suggest switching to a CRM the plugin happens to support. Its gotchas file uses Pipedrive as the example. One option is connecting through Zapier, which takes about ten minutes of setup, after which lead scoring and drafted follow-ups work from inside it. The other is exporting leads as a CSV whenever the owner wants a call list.